The `new-lead-intake` component is included in Zapier for Home Services, a plugin in the Claude marketplace. It performs three steps for a home service business. First it captures new leads through Zapier from Yelp, Angi, Thumbtack, CallRail and Facebook Lead Ads. It then adds those leads to Jobber, Housecall Pro or ServiceTitan, and according to the listing it "texts them back fast."